A greenhouse monitoring app written in Ruby asks Claude for watering advice. Its developer needs a response field that the installed gem has no method for, and is about to bypass the library and parse the JSON by hand.

The Anthropic Ruby SDK covers this. Every parameter and response object inherits from `Anthropic::Internal::Type::BaseModel`, which exposes all fields through `obj[:prop]` syntax, including fields the SDK doesn't know about. Ruby pattern matching in the form `obj => {prop: prop}` also works, and it destructures known fields.

```ruby
anthropic = Anthropic::Client.new
message = anthropic.messages.create(
  max_tokens: 1024,
  messages: [{role: "user", content: "When should I water the tomatoes?"}],
  model: :"claude-opus-5-6"
)

puts(message[:my_undocumented_property])
message => {content: content}
```

`:my_undocumented_property` is a placeholder for the real field name. Brackets are the route for an unknown field, and the pattern match suits a known one such as `content`.